Anyone who gets a risk detection alert from a self-hosted Claude Managed Agents server can see who else it was sent to. Each message is delivered to the whole list, so adding an address means that person gets every alert and is visible to the rest. The list that controls this is `recipients` in the `mail` block of the settings file, written in full as `mail.recipients`.